Organization settings in Claude.ai is where an Organization Owner on a Team or Enterprise plan prepares for the single-cell-rna-qc skill, which performs quality control on single-cell RNA-seq data. Before uploading it, the owner opens Organization settings, searches for "Skills", and clicks the first result. There, the owner makes sure that the switch for skills and the switch for code execution are both turned on.